**Forum Thread: "Version list shows 1.x and 2.x of `anthropic`. Which one do I pin?"**

*Question.* My Python app is on a 0.x release of the `anthropic` SDK. When I list versions I see both 1.x and 2.x entries. Is it simpler to take the highest number?

*Answer.* Those two majors are different kinds of move. SDK 1.x sends API version `2023-06-01` with its requests, while SDK 2.x sends `2026-10-21`. Adopting 2.x is therefore handled as an API version migration with its own procedure, apart from the 0.x to 1.x SDK upgrade. If you decide that the app stays on 1.x, the 0.x to 1.x path is the one you follow.

That path is intentionally short. Compared with the last 0.x release, 1.x dropped surface that had been deprecated for a long time, but no method was restructured and there is no new pattern to learn.

For the pin itself, look at what PyPI really offers before you write anything. You can run `pip index versions anthropic`, or fetch the package metadata and read the keys of its `releases` object:

```bash
curl -s https://pypi.org/pypi/anthropic/json
```

Choose the newest 1.x in that list. The check matters because a requirement naming an unpublished release cannot be installed; had the list contained no 1.x at all, the right move would be to stop without writing a pin. Should you ever be working without network access, use `>=1,<2` and tell whoever reviews the change that the pin was never verified against PyPI.